While working in a local session in Claude Desktop, a freelance data analyst named Oksana saw a card suggesting a skill that suited her task. Her habit was to jot down the name of each suggestion and track it down afterwards, and she did the same for plugins suggested from a marketplace of her own.

That detour became unnecessary with Claude Desktop v1.26832.0 (2026-08-06). The release made it possible to add a suggested item directly from its suggestion card, in two cases: suggested skills in local sessions, and plugins that come from the user's personal marketplaces. With that version or a later one installed, Oksana adds the skill or plugin from the card at the moment it appears and carries on with her analysis.